A competitive intelligence librarian has a paid pipeline database and asks where it fits among the public tools when mapping rivals to a drug.

The enumeration phase of asset-comps, a skill in Anthropic's anthropics/life-sciences repository, gives each tool a role. Licensed data, where the user has it, is the preferred starting point for pipeline and competitor data. The trial registry is the primary source. ChEMBL is used for target and mechanism enumeration. Web search fills the gaps, with queries such as:

```
[indication] discontinued program
[target] trial terminated
[indication] treatment guidelines
[target] inhibitor pipeline
[indication] phase 3 pipeline [current year]
```

The first two find withdrawn and failed programs, the third identifies the standard of care, the fourth finds same-target programs, and the last catches recent entrants. Her database therefore comes first.